**My loop breaks on the first `agent.message` from a Managed Agents session, since I figured a reply means the work is finished. I keep missing output. What's the real signal?**

Wait for `session.status_idle`. In Claude Managed Agents (beta), that is the event an agent emits when it has nothing more to do. An `agent.message` event carries text, and the agent can send text, call tools, and then send more text in the same task. In the Python SDK, where `stream` is an open stream from `client.beta.sessions.events.stream(session.id)`, print the messages and exit on idle:

```python
for event in stream:
    match event.type:
        case "agent.message":
            for block in event.content:
                if block.type == "text":
                    print(block.text, end="")
        case "session.status_idle":
            print("\n\nAgent finished.")
            break
```